Years of quick patches left a property-management backend with functions called `do_msg`, `q2` and `wx`, each taking arguments with no explanation. The developer is about to hand them to Claude as they are for a tenant help desk.

Both the labels and the bare arguments deserve a rewrite first. Tool names in the Claude API should be clear and descriptive: `send_email` for the messaging function, `search_database` for the query, `get_weather` for the weather lookup. Within each tool's `input_schema`, the JSON Schema describing its inputs, every property should also carry a `description` of its own. A sample value makes the expected format plain:

```json
"location": {
  "type": "string",
  "description": "City and state, e.g., San Francisco, CA"
}
```

These property descriptions come in addition to the tool-level `description`, which Claude uses to decide when to call the tool.